**Picking the transport for a remote MCP server**

Amara is about to list a brand-new translation service as a Model Context Protocol (MCP) server. An old template she copied describes the connection as `"sse"`, and she is unsure whether to keep it. She has no existing clients.

In the MCP Registry, which is in preview, the transport (the way clients communicate with the server) is set by the `type` property of the `remotes` entry in `server.json`. It takes either `"streamable-http"` or `"sse"`. Remote servers should use Streamable HTTP. The SSE transport is deprecated, so an `"sse"` remote should be published only to support existing clients.

Since nothing depends on SSE yet, Amara serves Streamable HTTP and writes:

```json
"remotes": [
  {
    "type": "streamable-http",
    "url": "https://translate.example.com/mcp"
  }
]
```